Users of a Claude API application may complain about a blank screen or a silent line before anything appears. The fixes for this mostly alter the perceived wait and do less for total time. An application can show a status line, speak a holding phrase, or skip thinking at the start. It can also stream the response or show the thinking display, with the caveat that a display setting can push the first text later.